Drivers at a drive-through coffee kiosk won't wait long, so the ordering assistant asks Claude for its quicker response setting on every call. The developer is about to name a backup model for declined requests and expects the SDK to adjust the request to suit whichever model receives it.

It doesn't adjust this setting. Client-side fallback, beta SDK middleware for the Messages API, sends the original request to the next model in the list after a refusal. If that request uses fast mode, the retry still carries `speed: "fast"`. A fallback model that lacks fast mode can make the retry fail.

Before shipping, the developer checks whether each model in the fallback list has fast mode. For any model that lacks it, `speed: "fast"` has to be removed from the retry. Anthropic's "Fallback with fast mode" guide shows how to remove it.